Staff at a behavioral health clinic keep copying text between Claude and their other workplace tools. They ask the administrator of their HIPAA-ready Claude Enterprise organization to link the tools directly and to let them ask questions across company information.

The Claude Enterprise features in question are MCPs / Connectors and Enterprise Search, also called "Ask Your Org." Both are available to use. The limit lies in Anthropic's Business Associate Agreement (BAA), the agreement for its HIPAA-ready services: sending data to third parties through either feature isn't covered.

That places the decision with the administrator. Administrators who enable MCPs / Connectors or Enterprise Search are responsible for ensuring that their workforce uses them in compliance with applicable legal obligations. Before enabling either one, the clinic's administrator should work out which third parties would receive data and tell staff what may be sent.